A design agency gives each client project its own Claude workspace and wants to script the creation. An engineer reuses the Developer API key scoped to an existing workspace, and finds that it can't manage workspaces through Terraform.

On the Claude API, the Anthropic Terraform provider treats workspaces, workspace members, external keys, OpenTelemetry destinations and the organization user data sources as one group. None of them accepts a workspace-scoped Developer API key. They take a federation rule with `org:admin`, a login with `--scope org:admin`, or an Admin API key.

Her choice depends on what the configuration changes. An Admin API key serves for `anthropic_workspace`. Once she also adds designers with `anthropic_workspace_member`, or changes an `anthropic_external_key` or `anthropic_telemetry_destination`, she should use an `org:admin` token instead of the Admin API key.